**Q: My Claude Code skill says `model: sonnet`, and we run on Bedrock. Am I right that it gets whichever Sonnet version the session uses?**

Yes, as of Claude Code 2.1.354. That release changed skills and commands that name a model family, rather than a specific version, to use the session's version of that family. It applies to all three family names:

```yaml
model: opus
```

```yaml
model: sonnet
```

```yaml
model: haiku
```

The change covers three providers: Amazon Bedrock, Google Cloud's Agent Platform and Microsoft Foundry. On any of them, a skill or command marked `model: sonnet` runs on the session's version of Sonnet, and one marked `model: opus` or `model: haiku` does the same for its own family.